Short answers come back fine from a report-writing agent at a property management company, but long quarterly summaries sometimes fail. The agent runs on a self-hosted Claude Managed Agents server, and its model calls pass through an internal proxy that collects each complete reply before sending it on.

That buffering is the first thing to change. A model gateway, which is a proxy that the team runs between the server and the model, must pass on streamed replies as they arrive. A streamed reply is delivered piece by piece, and if the gateway holds the pieces back, long replies can fail.

The fix is made in the gateway's own configuration: it relays each part of the stream on receipt. When first connecting a gateway, this should be configured before the Claude Managed Agents servers are restarted.